Tokens and configuration stay apart when you prepare a Helm install of a Claude Enterprise MCP tunnel. The connect token that an Owner creates in claude.ai is stored in a Kubernetes Secret, and the configuration points at Secrets by name: `tunnel.connectTokenSecret: tunnel-connect` and `certificates.setupTokenSecret: tunnel-setup`. Everything else that describes the install, meaning `tunnel.id`, `tunnel.domain`, the routes to your MCP servers, and any forward proxy settings that your network needs, is written into `values.yaml` ahead of the deployment.